**Q: What actually happens to the data when a zero data retention org calls a Claude API feature rated "No"?**

It leaves the arrangement. "No" in Anthropic's eligibility tables means the feature isn't eligible, and under Legacy ZDR or Enterprise Frontier Safeguards ZDR (EFS ZDR, in beta), whatever data that feature handles follows the feature's own documented retention policy. The MCP connector (`/v1/messages` with `mcp_servers`) is an example: it's rated "No", and its data is retained according to standard policy.

Don't count on the API to block the call, whether you're under Legacy ZDR, EFS ZDR or HIPAA readiness. These rules hold unless the feature's Details column says otherwise. Batch processing has such a note: under EFS ZDR, the Batch API refuses new batches for some organizations.